**Q: Checking my memory here: in the excel-demo xlsx skill's list of formula errors, `#NAME?` is the one for a cell reference that's invalid, correct?**

That description belongs to `#REF!`. The xlsx skill in the excel-demo of anthropics/claude-agent-sdk-demos lists four common Excel formula errors to fix after recalculating a workbook, and `#NAME?` means an unrecognized formula name. The full list is:

- `#REF!`: invalid cell references
- `#DIV/0!`: division by zero
- `#VALUE!`: wrong data type in a formula
- `#NAME?`: unrecognized formula name

These come up in the final step of the skill's workflow, where Claude reads the JSON returned by the `recalc.py` recalculation script, fixes the identified errors and runs the recalculation again.